Sampling (`sampling/createMessage`) is the Model Context Protocol (MCP) feature that allows servers to request LLM completions through the client. SEP-2577, created 2026-04-14, called it the most security-sensitive of the three features it deprecated, the other two being Roots and Logging. The proposal said Sampling creates attack surface for prompt injection and data exfiltration, and that removing it reduces this risk.